**Anthropic Java SDK 2.30.0**

Version 2.30.0 of the Anthropic Java SDK was released on 2026-05-06. For Claude Managed Agents it added support for multiagents and outcomes, for webhooks, and for vault validation. Separately from those API features, the client in this release gained support for proxy authentication.